**Reviewing a hand-written worker that only fetches jobs**

A developer at an architecture firm wrote his own worker for an agent that checks floor plan files. His first draft fetches a job, runs it, and moves on. A reviewer asks what else such a program is responsible for.

In Claude Managed Agents self-hosted sandboxes (beta), a custom worker calls the Environments Work endpoints directly to claim work items from the queue. It takes on what the Python, TypeScript, and Go SDK workers otherwise do for you.

His draft needs several additions. The worker acknowledges each work item. It sends heartbeats. It downloads the agent's skills. When the work is over, it stops the item.

These duties are only part of the job, which also includes respecting the session's permission policy and returning tool results. To see the whole behavior, he can read the SDK worker source, such as `src/anthropic/lib/environments` in the Python SDK.